A study coordinator is setting up a trial that enrolls both adults and teenagers. He needs to know which papers to prepare, who signs, and where each copy goes.

The clinical-trial-protocol skill in Anthropic's anthropics/life-sciences repository names the consent documents in protocol Section 10.1. Adults get an informed consent form (ICF). Minors under 18, if the study includes them, give assent. Optional consents cover future use of specimens or data and genetic research.

Two people sign and date the form: the participant (or the participant's LAR) and the person obtaining consent. The original is kept in the study records, a copy goes to the participant, and the consent is documented in the medical record. Because his trial includes participants under 18, he prepares an assent document alongside the adult ICF.